**I want to change how warm pods are managed in the Agent SDK Kubernetes example in claude-cookbooks. I'm guessing that logic isn't in the gateway's `main.py` but in a separate file?**

Correct, it is in `k8s.py`. The `gateway/` directory divides the work among three Python files:

- `main.py` is the FastAPI app that routes requests and reaps pods.
- `k8s.py` handles pod lifecycle and the standby pool, the warm pods the gateway keeps ready.
- `proxy.py` is the SSE relay, which passes along the agent's server-sent event stream.

The directory also has its own `requirements.txt` and `Dockerfile`. The neighboring `egress-proxy/` directory is smaller and holds only an `nginx.conf` and a `Dockerfile`. If all you need is a different number of warm pods, `STANDBY_POOL_SIZE` in the `agent-config` ConfigMap controls that.